Sign in with Claude (beta) has three approaches for an ID token algorithm mismatch or for an app with no library, and the first that fits is the one to use. First, set the library or service to ES256, if it expects RS256 but can verify ES256. Second, switch the app to RS256 in the Claude Console, if the library or service can't verify ES256. Third, verify the signature yourself, if no library selects the signing key for you.